**Three blocks for three kinds of compliance data**

A filing tracker has to store facts about itself, definitions for places its reference table does not cover, and the legal entities it follows. Anthropic's entity-compliance skill, in the claude-for-legal corporate-legal plugin, gives each its own top-level YAML key in `compliance-tracker.yaml`. Bookkeeping fields (`company`, `generated`, `last_updated`, `last_audit`) sit under `metadata`. Hand-added US states or countries go under `custom_jurisdictions`, which stays an empty list until a new jurisdiction is encountered. The tracked companies go under `entities`.

```yaml
custom_jurisdictions:   # manually added — US states or countries not in built-in reference table
  []                    # populated when a new jurisdiction is encountered
```